**`earlierNames: true` and finding Secrets before an uninstall**

`earlierNames: true` in the server values file of self-hosted Claude Managed Agents means that the Secrets you back up before a Kubernetes uninstall have different names. Without it, they are `cma-server-db` and `cma-server-keys`. To use an outside database again, copy three things from them: the database password, the encryption key, and any earlier keys in `CMA_STORE__CREDENTIALS_ENCRYPTION_KEYS_RETIRING`. Copy out the session files that you need at the same stage, because the uninstall erases the files of every session, old or new.